Low-quality responses fell by 68% as a proportion of output when a fine-tuned model was compared with its base model, according to Anthropic's case study on SK Telecom. The model in question is SKT's Telco fine-tuned model. The result appears among the outcomes that the Korean company achieved with Claude in Amazon Bedrock in its customer service operations.